A ski resort's operations engineer assumes that Claude will log in to the lift-maintenance server and check disk usage by itself, so she starts looking for a place to enter SSH credentials. Claude doesn't run commands through the bash tool on the Claude API, which makes that search unnecessary.

The bash tool is a client tool, meaning that the developer's own application does the executing. She includes the tool (current version `bash_20250124`) in a request. Claude answers with a `tool_use` block, a structured request that names the shell command it wants. Her application runs that command in a persistent bash session that it owns on the server, then sends the output back in a `tool_result` block. Claude reads the output and continues from there. Every command in this arrangement is executed by her code, never by Claude.